For months, a conference speaker scouting service handled interrupted research by resending the half-finished reply. Then a teammate switched on a beta option for all requests, and some of those resends started returning 400.

The option is Resumable Messages, which is in beta, and it changes how a paused turn of Claude's web search tool is continued on the Messages API. The API can pause a long-running search turn with `stop_reason: "pause_turn"`. When the request enables Resumable Messages, the paused response is continued with its resumption token. A continuation request that enables Resumable Messages but carries no token can return a 400 error, so the service must keep each paused response's token and include it when continuing.

One limit shifts as well. In a turn resumed with a resumption token, `max_uses` applies per request, so the whole turn can make more than `max_uses` searches.